**How can I confirm that my self-hosted Claude Managed Agents sandboxes really use `runc` and land on the right nodes?**

Start by running a session, so that a sandbox pod exists to inspect. Then list the RuntimeClass and the sandbox pods:

```bash
kubectl get runtimeclass runc
kubectl -n cma get pods -l anthropic.com/role=sandbox \
  -o custom-columns=NAME:.metadata.name,RUNTIME:.spec.runtimeClassName,NODE:.spec.nodeName
```

Output from the first command should give `runc`, the standard container runtime, as the handler. In the second listing, find the session's pod and check two columns: `RUNTIME` should read `runc`, and `NODE` should name one of the nodes that you reserved for sandboxes.